**Reference: recurring loops with Claude Tag**

**Definition.** In Claude Tag, Anthropic's product for working with Claude in Slack, a loop is something a user asks Claude to create to handle a cyclical task. A loop can act on a schedule or in response to unusual changes. Anthropic's data team noted in an August 13, 2026 article that much data work recurs, including pipeline health checks and KPI monitoring, and listed four kinds of loop it had implemented.

**Proactive readouts.** Before a weekly standup, Claude summarizes what moved last week, how that compares with the week prior, and what is worth noting.

**Test monitoring.** While the team watches a launch or an experiment, Claude posts readouts multiple times a day. The team recounted one experiment in which Claude noticed that the settings had changed partway through, which helped the team catch and fix the problem early.

**Observability.** These loops watch pipelines and dashboards, with two responses:
- After a pipeline failure, Claude begins investigating, drafts a fix, and pings the person on call.
- After an unexpected KPI move, Claude offers likely explanations, such as a holiday effect or an upstream data change, and checks them before anyone opens a dashboard.

**Triage.** One loop tracks the team's data questions channel. Each new question gets one of three treatments: Claude answers it directly, starts a deeper investigation, or brings in a human. The team says most of the work is already done by the time one of its members checks.

**Designing a new loop.** Claude can assist with this step too. Anthropic's suggestion is to ask @Claude what repetitive jobs it has seen in your channels and how it can help.